A parent-organization key is a Compliance Access Key with wide reach on the Security posture endpoint of Claude Platform's Compliance API: it can name any linked organization in the `organization_id` path segment. That reach does not turn into batching. A call still returns the security control results of exactly one organization, so five linked organizations need five calls. A key issued for a single organization is narrower and can name that organization alone.